**Flashcards: S3 storage for Enterprise Frontier Safeguards**

These cards cover the Terraform setup of a customer-held bucket for Enterprise Frontier Safeguards (EFS).

**Front:** Which resource exists only in Terraform state, and why?
**Back:** `terraform_data.first_external_id`. It records `local.external_id` with `ignore_changes = [input]`, so the bucket policy can verify that later applies reuse the same `organization_id` and `user_profile_id`.

**Front:** What does `"-replace=terraform_data.first_external_id"` cost?
**Back:** Combined with new ids passed by `-var`, it gets past that check and changes the role names. Once "Test setup" has passed, Anthropic can then no longer reach the bucket.

**Front:** With `transcripts_expiry_days` at 28 and `review_expiry_days` at 2555, when does a file in `review-summaries/` expire?
**Back:** After 28 days. It matches `anthropic-efs-review-expiry` (prefix `review-`; current and noncurrent versions both use `review_expiry_days`) and `anthropic-efs-review-summaries-expiry` (`transcripts_expiry_days`, 3 noncurrent days), and the shorter applies. A file in `transcripts/` also lasts 28 days, then 3 more as a noncurrent version.

**Front:** Where do the four S3 Inventory configurations report?
**Back:** Into the same bucket: `anthropic-slab` and `anthropic-media` to `inventory`, `anthropic-safeguards-slab` and `anthropic-safeguards-media` to `safeguards-data/inventory`. All are `Daily`, `Parquet` and `included_object_versions = "All"`, with `Size`, `LastModifiedDate`, `ETag`, `StorageClass`, `IsMultipartUploaded` and `EncryptionStatus`.

**Front:** Which S3 actions does `anthropic-ingest` allow?
**Back:** `s3:PutObject`, `s3:AbortMultipartUpload` and `s3:ListMultipartUploadParts` on `slab/` and `media/`, and on those folders under `safeguards-data/`.

**Front:** Which folder does `anthropic-read` reach that `anthropic-ingest` does not?
**Back:** `slab-manifest/`. The read policy grants `s3:GetObject` and `s3:GetObjectVersion`, with `s3:ListBucket` and `s3:ListBucketVersions` limited by prefix, and it covers the `safeguards-data/` counterparts too.

**Front:** How do their KMS grants differ?
**Back:** Ingest has `kms:GenerateDataKey` and `kms:Decrypt`; read has `kms:Decrypt` only. Both are confined to the bucket's key through S3 by `kms:ViaService`.